The AppFolio Realm-X connector for Claude has one entry under the Tools heading of its Claude marketplace listing, and that entry is `chat`. No other tool is listed, although the listing describes a range of work in AppFolio, including data analysis, reports and presentations, workflows, and actions across leasing, maintenance, accounting, and communications.